For a detailed participant list, the partner-built Zoom plugin's sample reads `response.data.participants` from `/report/meetings/{meetingId}/participants`. Details of a past meeting come from `/past_meetings/{meetingId}`, and basic metadata from `/meetings/{meetingId}`. All three paths sit under `https://api.zoom.us/v2` and take a Bearer token in the `Authorization` header, as in this call:

```javascript
const response = await axios.get(
  `https://api.zoom.us/v2/past_meetings/${meetingId}`,
  { headers: { 'Authorization': `Bearer ${token}` } }
);
```

Together they make up the plugin's Pattern 5, REST API + Reports.